**Q: My coworker's Claude message box has a Chat/Cowork toggle and mine has nothing. What could be hiding it?**

On accounts with the legacy setup, where the message box shows **Chat** and **Cowork** as separate options, those options are hidden in cases such as these four. Chat and Cowork may be combined for your account, so you describe the task in any new conversation. Incognito may be on, and Cowork isn't available in an incognito chat. Your organization may have turned off Cowork, which **Settings > Cowork** in Claude Desktop reports. Finally, on Team and Enterprise plans, Cowork on the web and mobile needs **Cowork in the cloud**, which may be off for you. It is off by default on Enterprise plans.